**Questions and answers: using Tinyphone for a phone with fewer apps**

*Is Tinyphone only for children's phones?*
No. Tinyphone, a plugin listed in the Claude marketplace, says in its listing that it keeps only the apps a user chooses on a kid's or a parent's iPhone. One of its skills, tinyphone-focus-phone, also covers a person's own iPhone or an old one from a drawer.

*Which setups does that skill name?*
It names three ways to run a phone with fewer apps through Tinyphone: Essentials, Dumbphone or iPod.

*Can the phone change when more is needed?*
Yes. The tinyphone-focus-phone skill includes moving to another mode for a while when the user needs it.

*What does Tinyphone require?*
The listing says that Tinyphone for Mac on macOS 27 is needed.

*How does this compare with buying a dumb phone?*
That question belongs to the tinyphone-compare skill, which compares Tinyphone with the dumb phones Light Phone, Wisephone and Punkt.

*What else does tinyphone-compare include?*
Screen Time and Assistive Access are both in the comparison. So are four kid phones, namely Gabb, Bark Phone, Pinwheel and Troomi, together with Jitterbug as the option for an older parent.